"Serving infrastructure" names the parts of the system that surround a Claude model's weights. Among its components are the request router, the safety classifiers and the sampling logic. Any of this infrastructure can change over time. Pinning a model ID, that is, sending a specific ID such as `claude-sonnet-5` for Claude Sonnet 5, holds the weights constant but places no such hold on these surrounding components.